More than 20 detection rules, spread over dangerous commands, the exfiltration of secrets and risky on-chain actions, is the coverage that one security plugin for AI agents claims on the Claude plugin marketplace. The figure, written there as "20+", comes from the plugin's own listing. It belongs to GoPlus AgentGuard, which also exposes tools for scanning skills and simulating Web3 transactions.